To connect an MCP client to whiteboards in Zoom, the recommended address is `https://mcp-us.zoom.us/mcp/whiteboard/streamable`, which uses the Streamable HTTP transport. A second address, `https://mcp-us.zoom.us/mcp/whiteboard/sse`, uses SSE and serves as the fallback. Both belong to Zoom's Whiteboard MCP server, and the Zoom plugin in the anthropics/knowledge-work-plugins repository documents them, with those recommended and fallback labels, in its skill named `zoom-mcp/whiteboard`.